**Runbook: moving a real-estate listing pipeline to Claude Opus 5.6**

The pipeline makes three Claude API calls per listing. Each one used to close with a prefill, meaning a partial assistant message for Claude to continue. Claude Opus 5.6 (`claude-opus-5-6`), like other Claude 4.6 and later models and Claude Mythos Preview, answers such a request with a 400 error.

**Step 1. Delete the closing assistant messages.** Leave assistant messages that sit earlier in a conversation where they are, since the restriction covers the last assistant turn only.

**Step 2. Fix the extraction call.** It prefilled an opening brace to force JSON. Begin by spelling out the required structure in the prompt. Claude 4.6 and later models can reliably match complex schemas when told to, and adding retries helps further. The other route is structured outputs, the feature built to make Claude's responses follow a schema that you supply. The same two options apply to YAML and similar formats.

**Step 3. Fix the property-type call.** It must return one of house, apartment or land. Define a tool with an enum field, a field limited to a fixed list of values, and put those three labels in it. Structured outputs work for classification too.

**Step 4. Fix the summary call.** It prefilled `Here is the requested summary:\n` so that no introduction appeared. Add this to the system prompt:

```text
Respond directly without preamble. Do not start with phrases like 'Here is...', 'Based on...', etc.
```

Three alternatives exist: have Claude write inside XML tags, use structured outputs, or use tool calling. An introduction may still slip through now and then, so remove it in post-processing.